**"Couldn't check this channel just now. Please try again in a moment."**

This Claude Tag reply means Claude couldn't complete its check for guests in the Slack channel. Either the guest-policy lookup or the Slack membership check briefly failed. Claude declined that reply rather than risk posting where a guest might see it. The message isn't a configuration error, and mentioning Claude again usually clears it.